**Skills API: which SKILL.md frontmatter keys are allowed?**

Six, all from the Agent Skills spec:

- `name`
- `description`
- `license`
- `compatibility`
- `metadata`
- `allowed-tools`

Three distribution paths share this list: the Skills API, skill uploads to claude.ai, and packaging with `package_skill.py` from the anthropics/skills repository on GitHub. Fields that only Claude Code defines, such as `when_to_use`, `disable-model-invocation` or `argument-hint`, aren't permitted on any of them. An extra key isn't skipped, either. Packaging or upload stops with a hard error, so remove those keys from `SKILL.md` before you send the skill through one of these paths.